The long-form prose baseline of Claude Opus 4.8 has three traits. Its style tends to be direct and opinionated, validation-forward phrasing is minimal, and emoji appear sparingly. Any new model can bring a shift in long-form writing style, so style prompts deserve another look. If your product depends on a particular voice, re-evaluate those prompts against this baseline.